**Quick one: our release is named `tools-tunnel`, not `mcp-tunnel`, and it runs in two clusters. How do I load our new CA and key?**

For a Helm install of a Claude Enterprise MCP tunnel with your own certificate authority (CA), use `tools-tunnel` wherever the steps say `mcp-tunnel`, and do the work in both clusters. From the directory holding the new `ca.crt` and `ca.key`, create a Secret under a new name that isn't already in use:

```bash
kubectl -n tools-tunnel create secret generic <new-name> \
  --from-file=ca.crt --from-file=ca.key
```

Before editing your values, write down the Secret name that `certificates.caSecret` currently holds. You need it if you go back, and again when you delete that old Secret at the end. Then set `certificates.caSecret` to the new name and rerun setup.